# Questions and answers: surprises in the chat-sdk Managed Agents quickstart

These answers concern the Chat SDK × Claude Managed Agents quickstart, a browser research analyst at `managed-agents/chat-sdk` in anthropics/claude-quickstarts.

**Why does the reply appear all at once?**
Token-by-token streaming relies on token previews, called `event_deltas`. According to the quickstart's README, these are gated per organization while the 2026-07-01 Managed Agents update rolls out. An organization without the gate gets whole replies, and everything else still works.

**Why is there now a second analyst agent?**
Running `npm run setup` again creates a duplicate, because that command is one-time provisioning. After editing `setup/agent-config.ts`, the file holding the agent's name, model and system prompt, the right command is `npm run update-agent`. It publishes the config to the existing agent as a new version.

**Why does the server bind only to loopback?**
The demo `getUser` function in `src/bot.ts` trusts every caller, so the default bind is deliberately loopback. Put a real session lookup in its place before setting `HOST`. Any deploy that goes out earlier should keep platform-level access protection turned on.

**Where does the server keep conversations?**
It does not keep them. The conversation ID used by `useChat` is itself the ID of a Managed Agents session. The sessions API supplies the sidebar, and a past transcript is rebuilt by replaying that session's event log.

**Does the app have to implement compaction or prompt caching?**
No. Both happen inside the Managed Agents session rather than in the quickstart's server.